# Worked example: reading `startEmbeddedMeeting`

The `zoom-meeting-sdk-web` skill of the partner-built Zoom plugin for Claude gives this minimal implementation for Component View, the embeddable option of the Zoom Meeting SDK for Web:

```ts
import ZoomMtgEmbedded from '@zoom/meetingsdk/embedded';

const client = ZoomMtgEmbedded.createClient();

export async function startEmbeddedMeeting(meetingNumber: string, userName: string, password: string) {
  const sigRes = await fetch('/api/signature', {
    method: 'POST',
    headers: { 'Content-Type': 'application/json' },
    body: JSON.stringify({ meetingNumber, role: 0 }),
  });

  if (!sigRes.ok) throw new Error(`signature_fetch_failed:${sigRes.status}`);

  const { signature, sdkKey } = await sigRes.json();

  await client.init({
    zoomAppRoot: document.getElementById('meetingSDKElement')!,
    language: 'en-US',
    patchJsMedia: true,
    leaveOnPageUnload: true,
    customize: {
      video: { isResizable: true, popper: { disableDraggable: false } },
    },
  });

  await client.join({
    signature,
    sdkKey,
    meetingNumber,
    userName,
    password,
  });
}
```

The first two statements bring in `ZoomMtgEmbedded` from the `/embedded` path of the package and build a client instance with `createClient()`. Since the API is Promise-based, the function awaits both `client.init()` and `client.join()`.

Before either call, the function asks a sample backend endpoint, `/api/signature`, for credentials. It sends the meeting number and `role: 0` as JSON in a POST request, throws if the response is not ok, and otherwise takes `signature` and `sdkKey` from the body for use in the join.

Within `client.init()`, `zoomAppRoot` points at the DOM element that will host the meeting. The language is `'en-US'`, `patchJsMedia` and `leaveOnPageUnload` are both `true`, and the `customize.video` object has `isResizable: true` with `popper.disableDraggable` set to `false`.

The last field of the join is spelled `password`, all lowercase. Component View does not use `passWord`, and the skill lists that spelling, along with signature generation, as something to check after a join error.